**Must object values passed to `ant` be valid JSON?**

They can be, but they don't have to be. A developer creating a beta session from the terminal may leave keys unquoted and skip the quotes around strings, since the Claude API's `ant` CLI reads a relaxed YAML-like syntax in structured fields alongside strict JSON. Single values such as an environment ID or a title simply go to their own flags.

```bash
ant beta:sessions create --title "CLI docs test session" \
  --environment-id env_01595EKxaaTTGwwY3kyXdtbs \
  --agent '{type: agent, id: agent_011CYm1BLqPXpQRk5khsSXrs, version: 1}'
```